**Q: Where do I choose which tools Claude gets from a remote MCP server? The `mcp_servers` entry only has a type, URL, name and token.**

That choice lives in a separate object. The MCP connector, a beta Messages API feature for reaching remote Model Context Protocol servers, keeps connection details in `mcp_servers` and tool settings in an MCP toolset (MCPToolset), which is an entry in the `tools` array. The toolset decides which of the server's tools are enabled and how they are configured.

Two fields are required. `type` must be `mcp_toolset`, and `mcp_server_name` must match a name from `mcp_servers`. Four fields are optional: `default_config`, `configs`, `cache_control` and `tools`.

```json
{
  "type": "mcp_toolset",
  "mcp_server_name": "example-mcp",
  "default_config": {
    "enabled": true,
    "defer_loading": false
  },
  "configs": {
    "specific_tool_name": {
      "enabled": true,
      "defer_loading": true
    }
  }
}
```